# Decision guide: stopping `.mcpb` and `.dxt` servers in Claude Desktop on 3P

A desktop extension is an `.mcpb` file, and plugins can bundle MCP servers as `.mcpb` or `.dxt` files. Which managed configuration key stops them in Claude Desktop on third-party (3P) depends on how the file arrived and on the app version.

**Is it an installed desktop extension?** No action is needed. Installed `.mcpb` extensions don't load while `isDesktopExtensionEnabled` is `false`, and `false` is the default.

**Is it bundled in a plugin, on Claude Desktop 20.10192.0 or later?** Choose either setting below. Each keeps the app from starting these servers, and each covers your organization's plugins too.

- Set `isDesktopExtensionEnabled` to `false` explicitly. An unset key doesn't stop plugins' files.
- Set `isDesktopExtensionSignatureRequired` to `true`. A signature is no exemption here, because signed files in plugins are stopped as well.

**Is it bundled in a plugin, on a version before 20.10192.0?** Neither desktop extension key stops the file on those devices. Use `isLocalDevMcpEnabled` or `allowedPluginMcpServers` there.

**Do you want to name the servers that plugins may bring?** Give `allowedPluginMcpServers` a list of URL patterns, and plugin-bundled servers are limited to the ones you name. To admit no plugin-bundled server, make the list empty.

**Does the switch already look off?** That proves nothing about the key. **Allow desktop extensions**, in both the Enterprise Admin Console and the in-app configuration window, shows as off when `isDesktopExtensionEnabled` has never been set. Flip it on, flip it off, and save your changes to store a real `false`.